`metadata.user_id` is an optional field in the Claude Messages API request body that holds an external identifier for the user associated with the request. Anthropic may use it to help detect abuse. The value is a string of up to 512 characters and should be a UUID, a hash value or another opaque identifier. Identifying information such as a name, email address or phone number must not be included.

```json
{"metadata": {"user_id": "3f2b8c1e-7a4d-4e59-9c06-1b5d2a8f6e70"}}
```